The request parameter `temperature` has a fixed valid range when a call uses Claude API version `2023-06-01`: from 0.0 to 1.0. An invalid value is refused with a 400 `invalid_request_error`. This fragment, for example, is out of range:

```json
{ "temperature": 1.5 }
```

The range applies only where the parameter is accepted. Claude Opus 5.6, Opus 5.5, Opus 5, Fable 5/5.1/5.2, Opus 4.8 and Opus 4.7 reject `temperature` outright, Claude Sonnet 5.6 can accept only a default value, and version `2026-10-21` rejects it for every model.